A developer reviewing how Claude builds spreadsheets wonders whether every run should begin by installing Python packages. Anthropic's xlsx skill, in the anthropics/skills GitHub repository, says no. It states that `openpyxl`, `pandas` and `markitdown`, the three tools it uses for editing workbooks, moving bulk data and taking a quick look at a sheet, are preinstalled. Its wording is: "do not run `pip install` first; write the script and import directly." Installation is a fallback with a narrow condition. Only if an import fails, or the `markitdown` command is missing, does the skill tell Claude to `pip install` the missing package. So the expected order is to write the script, import what it needs, and install something only after one of those two failures has actually appeared.